**Q: I exported a new `ANTHROPIC_BASE_URL` in my terminal, but Claude Code still hits the old gateway. Shouldn't the shell win?**

It's the other way around. If the same variable is set by a shell export and by the `env` block of a Claude Code settings file, Claude Code applies the settings-file value. Look for an older `ANTHROPIC_BASE_URL` in the `env` block of a file such as `~/.claude/settings.json` or the project's `.claude/settings.local.json`, and update it there. The same precedence covers the credential variables, such as `ANTHROPIC_AUTH_TOKEN`. To see what is in effect, run `/status` in a session: it shows the base URL and the credential source that Claude Code is using.